The Clear Street Studio connector, which links Claude to a user's Clear Street accounts, lists five tools related to margin. Two have `regt_margin` in their names, two have `portfolio_margin` and one has `market_maker_margin`. Like the connector's other tools, each carries the prefix `studio-public-api.`:

```
studio-public-api.get_regt_margin
studio-public-api.create_regt_margin_simulation
studio-public-api.get_portfolio_margin
studio-public-api.get_portfolio_margin_details
studio-public-api.get_market_maker_margin
```